**To save time I generated my reference answers with one of the two models I'm comparing through the Claude API. The answer file is also somewhere the system under test can get at it. That just adds a bit of noise, doesn't it?**

It's worse than noise. You have two separate defects: gold answers (the references you grade against) derived from a model under comparison, and reachable ground truth. An eval audit puts each in the top severity level, among problems likely to make the results actively misleading. The lower level holds issues that add noise or limit generality without flipping conclusions, and neither of yours belongs there. In an audit report they come first, each with specific evidence and one concrete suggested change.